**`list` or `policy`: which attestation type should I use?**

*A policy attestation on a Claude API user profile has a `type`. What's the difference between the two?*

The type says how your platform established the attestation. With `type: "list"`, you found the end customer in a version of the attestation key's eligibility list, and `eligibility_list_id` (prefixed `elst_`) identifies that version:

```json
{
  "policy_attestations": {
    "efs_edc_20261119": {"type": "list", "eligibility_list_id": "elst_..."}
  }
}
```

With `type: "policy"`, your platform itself applied the definition in the key's policy. Only platforms that Anthropic has approved to apply the definition themselves may use it, and others use `list`. Either way, sending `policy_attestations` to `POST /v1/user_profiles` needs the `platform-efs-attestation-2026-11-05` beta header and Anthropic's approval of your platform.